SEP-1686, the Model Context Protocol (MCP) proposal for tasks created on 2025-10-20, contains code examples that are non-normative pseudocode. They were written against the v1 SDKs. The examples illustrate the design of the experimental tasks feature from the `2025-11-25` specification, and they set no requirements of their own. Authoritative requirements come from the current MCP specification and its changelog.